**Can I plug Anthropic's triage cost figures into a forecast for a different Claude model? What rates and thinking settings are baked in?**

The figures are specific to Claude Sonnet 5. In Anthropic's input trimming and context lifecycle measurement of August 19, 2026, each cost is the mean of three runs, computed from the responses' usage fields at Claude Sonnet 5's list prices. Cache writes were priced at $2.50 USD and cache reads at $0.20 USD per million tokens. Those rates belong to that model, and the price of a cache read differs by model, so recompute with your own model's prices. The requests carried no thinking setting, which left thinking at the model's default, and about 3 in 10 responses included thinking.